BigCartel Sales & CRO Skills - Automations.app is a plugin listed in the Claude marketplace on claude.com. It audits the URL of a Big Cartel shop and turns weak traffic, carts or sales into focused conversion tests. The plugin includes 10 skills, among them audit-big-cartel-store and audit-big-cartel-cart-and-checkout, and it also comes with optional guidance for setting up Poptin.